For working with webinar events, the tools listed for the Livestorm plugin on the Claude marketplace are `livestorm_create_event`, `livestorm_get_event`, `livestorm_list_events` and `livestorm_delete_event`. Sessions have a parallel set: `livestorm_create_event_session`, `livestorm_get_session`, `livestorm_list_event_sessions` and `livestorm_delete_session`. Every one of these eight tool names begins with `livestorm_`, the prefix that the Livestorm plugin uses for all of its listed tools.